**When are an Agent Skill's instructions loaded, and how long should they be?**

*I write long instructions. My hope was that the agent only reads the paragraphs it needs from `SKILL.md`. Does it, and is there a size I should aim for?*

It reads all of them. Agent Skills use progressive disclosure, a scheme that loads a skill in stages, and instructions are the second stage. Once the agent activates a skill, the full `SKILL.md` body (the Markdown after the frontmatter) is loaded. The recommended size for that body is under 5000 tokens. The figure is a recommendation rather than a format rule. If your instructions run longer, move the detail into referenced files, which belong to the third stage and load only when required.